Each Claude Enterprise MCP tunnel is tied to the organization that created it and serves that organization alone. A different organization cannot be served by the same tunnel. This restriction is not caller authentication, which the tunnel does not perform, so the private Model Context Protocol (MCP) servers behind it should require OAuth themselves.